**Different Cyber Verification Program tiers within one company**

The Cyber Verification Program (CVP) allows different parts of a company to hold different tiers. Each Claude organization has to submit its own application. Inside a single organization, the program is assigned by workspace in Claude Console and by role in Claude Enterprise. Team plans are the exception, since they cannot split access between users.